A consultant named Tomasz has written a small report that shows a client where a Slack channel's guest rules for Claude come from. The client now wants the same report for the model, the reply behaviour and the instructions, and Tomasz wonders whether each one needs separate handling.

One piece of logic covers all four. In the public-beta Anthropic Terraform provider, the `anthropic_beta_claude_tag_slack_channel` data source describes a Slack channel set up for Claude Tag, and its `sources` attribute gives, for each setting, the settings level the value comes from. `sources.model` and `sources.reply_mode` have an identical nested schema, and it is the same one that `sources.guest_policy` and `sources.instructions` use. All four contain `default`, `slack_channel`, `slack_default`, `slack_grid_channel`, `slack_parent_channel` and `slack_workspace`, with the same attributes inside each, so whatever Tomasz wrote to read `sources.guest_policy` fits the other three once the setting's name is swapped.